**Questions and answers about the Long Session plugin**

*Where is Long Session listed?*
It appears among the plugins on the Claude marketplace, at claude.com/marketplace/plugins/long-session.

*What does it do?*
The listing summarizes three functions. At session start, the plugin adds a measured git and handoff board. It checks CLAUDE.md and skill files against size budgets. When the context passes a token threshold, it tells Claude to write a handoff, meaning a document from which a fresh Claude Code session can continue the work.

*Does it connect to the network?*
No. The listing describes Long Session with the words "Local Python, no network."

*Which hooks come with it?*
A hook is a piece of the plugin that runs when a specific event happens. Long Session has three:

- PostToolUse, which runs after a tool call
- SessionStart, which runs when a session starts
- UserPromptSubmit, which runs when a prompt is submitted

*How are oversized files handled?*
The plugin includes a component named "budget" for this purpose. It measures files against their size budgets and offers suggestions for trimming the ones that exceed them.

*Which files does "budget" cover?*
It checks CLAUDE.md, rules and skills, along with other configured files.